One chronic bottleneck, or a changelog with a year of memory-bug patches, can now be reason enough to migrate a codebase to a new language. The threshold dropped with the price: a million-line port formerly meant $3 to $4 million in engineering resources across four years. It is not free, since execution still runs to tens or hundreds of thousands of dollars or more, so a business case remains necessary. These are the claims of Anthropic's July 2026 article "How Anthropic runs large-scale code migrations with Claude Code."